Mei is the only tester at a startup about to release a server that connects assistants to its scheduling product. The developers have checked that valid requests work. She needs a plan for everything else.

The best practices reference in the mcp-builder skill, from the anthropics/skills repository, says comprehensive testing of an MCP server should cover five areas:

- **Functional testing** verifies correct execution with valid and invalid inputs.
- **Integration testing** exercises interaction with external systems.
- **Security testing** validates auth, input sanitization and rate limiting.
- **Performance testing** checks behavior under load and timeouts.
- **Error handling** tests ensure proper error reporting and cleanup.

Measured against that list, the developers have done only part of the first area, since invalid inputs are still untested. Mei builds her plan with one heading per area and fills in cases for the remaining four.